**Q: Why does the inventory planner care when I counted my stock? I'd just be uploading the export and moving on.**

A: The accuracy of everything downstream depends on that date. The inventory-planner skill in Anthropic's Small Business plugin tells Claude to ask for the as-of date of the stock count, and it describes a stale count as "the most common silent error here." Claude has to ask because the date is almost never in an exported CSV file. In the skill's words, it is "the difference between a stockout date that is right and one that is two weeks late." In the skill's worked example, Okonkwo Mechanical's stock count was dated 3/15 and confirmed with Ray, who had counted the shop shelf.